**How do I get the old Claude layout back, and what do I lose?**

Tried the redesign, not for me.

**Answer:** On your computer, in Claude on the web or Claude Desktop, leaving the beta new look takes three steps:

1. Click your initials or name in the lower left corner.
2. Select "Back to the old look."
3. Click "Switch back."

Your chats and pins stay. Sections, the sidebar groups you made under your own headings, are the one thing to watch: on some plans they are hidden until you return to the new look.